**Q: Is there something like effort, but for an entire agent run?**

Task budgets fill that role. The Building blocks workshop README in Anthropic's `anthropics/cwc-workshops` repository describes them as the same idea as effort applied to a whole agent loop. Effort, in the README's words, is "the dial to reach for before you reach for a different model."

The two differ in release status according to that README: effort is generally available, while task budgets are in beta under the identifier `task-budgets-2026-03-13`. Task budgets don't get a program of their own among the six. They appear in a comment at the bottom of `05_effort.py`, the workshop's effort program.